**Skipping the plumbing for a volunteer roster bot**

Working alone on a food bank's shift-matching assistant, a developer would rather spend time on the roster lookups than on a `while` loop that shuttles messages back and forth.

Claude Platform's tool runner fits, because it runs the tool-call loop for you. Written by hand with the Python SDK for a model such as `claude-opus-5-6` with adaptive thinking, that loop has several duties. It sends a request, appends the whole response to `messages` with its thinking blocks unchanged, and checks whether `stop_reason` is `tool_use`. If so, it returns one `tool_result` for each `tool_use` block in a user message and repeats.

The tool runner is the alternative to maintaining that code. A developer who keeps a hand-written loop instead should, before production, handle other stop reasons such as `max_tokens` and limit the requests in a turn.